Who has access to Claude, and where does privileged access create risk? Answering that for Claude Enterprise means matching every Claude account against identity provider, endpoint, and cloud data. Rapid7 Surface Command performs this matching. Through the Claude Compliance API, it pulls organizations, users, roles, groups, and settings into a single inventory of assets and identities that security teams can review.